**Connecting without the extra GET request**

Leilani tests a Streamable HTTP server through a staging proxy that mishandles long-lived `GET` requests. Each time the MCP Inspector connects, she sees such a request in the proxy logs and wants to run her tests without it.

That request is the standalone `GET` notification stream. The field `suppressNotificationStream` in the server's Inspector catalog entry tells the Inspector not to open it. The default is `false`.

```json
{
  "type": "http",
  "url": "https://api.example.com/mcp",
  "suppressNotificationStream": true
}
```

The setting applies only to legacy-era Streamable HTTP connections. The era comes from the entry's `protocolEra` field, which takes `legacy`, `auto` or `modern` and defaults to `legacy`. Leilani's entry leaves it unset, so the setting takes effect. It does not apply to modern connections, SSE servers or stdio servers.